Animals in trail-camera photos are often half out of frame, and a wildlife survey tool crops each one using the box Claude returns. Occasionally the box extends a few pixels past the picture's edge, and the converted crop reaches outside the original file.

Coordinates from the Claude API are pixel positions in the resized image Claude processed, and a point can fall slightly outside it. Rescaling carries the overshoot onto the original. The fix is to clamp, meaning to limit each value to the resized image's dimensions, before rescaling. In Python:

```python
x = min(max(x, 0), resized_w)
y = min(max(y, 0), resized_h)
orig_x = x / resized_w * original_width
orig_y = y / resized_h * original_height
```

`resized_w` and `resized_h` are the processed image's dimensions without padding, computed from the upload's size and the limits of the called model's resolution tier.